**Dependent tasks blocked by work that is already finished**

A task that refuses to start may be waiting on another one whose work is done but was never marked complete. Verify the earlier work first. You can then set its status by hand, or have the lead session prod the teammate responsible for it. This lag in task status is a current limitation of agent teams, the experimental Claude Code feature in which a lead assigns tasks to teammate instances.